**Billing and unfinished turns with automatic Resumable Messages**

Automatic resuming in the Anthropic SDKs, part of the Claude API's Resumable Messages beta, returns several requests as one response, and the API bills each of those requests. The combined response can still be unfinished. That can happen when the turn reaches the limit set on resuming requests, such as `max_resumes=3` on Python's `BetaAutoResumeMiddleware`, or when the turn gets no resumption token. The application has to check the last response.